# Troubleshooting: Claude Tag can't reach a service that works in Claude Code

**Symptom.** A task succeeds with Claude Code in the terminal, where an MCP server listed in `.mcp.json` gives access to an external service. Tagging `@Claude` in a Slack channel with the same task starts a Claude Tag session that can't reach the service.

**Cause.** Claude Tag doesn't load MCP servers from `.mcp.json`. Committing the file to the repository doesn't change this. For access to external services, a session relies on the connections that an admin set for the channel. A connection links the channel to one service and holds that service's credentials.

**Fix.** Ask an admin to add a connection for the service. This is the way to change what sessions can reach for everyone, and the new connection applies to every session in the channel, not only to the thread that needed it.

**If the task needs an API key.** Secrets and API keys follow the same route. An admin provisions them as channel connections, and the credentials are added to requests at the network layer, outside the sandbox where the session runs.

**A similar symptom with a different cause.** If Claude also seems unaware of the project's conventions, check whether the repository was cloned. Every Claude Tag session begins in a fresh sandbox with no repository checked out, and the repository's Claude Code configuration takes effect only after a clone. Claude clones when the Slack message names a repository that an admin has granted to the channel. Confirm the grant with an admin and name the repository in the message. A successful clone still won't load the servers in `.mcp.json`.